**How Smartsheet's engineers adopted Claude Code, step by step**

Smartsheet, a work management software company, deployed Claude Code to its engineering team in early 2026. Its account of that adoption can be arranged as five practices, with results as Smartsheet reported them.

1. **Identify what the current tools cannot do.** Smartsheet's earlier AI coding tools went no further than line-level completion, while data sat split among Snowflake, service databases and internal APIs.
2. **Treat adoption as a question of knowledge and culture.** Drew Garner, SVP of AI & Data Platform, held that most companies mistake a knowledge problem for a tools problem. In his words, "You have to change your culture to be OK with letting the tool write code for you, and then go further: teaching it your team's patterns."
3. **Organize agents around the development process.** The team built a 9-agent SDLC (software development life cycle) template. It covers architecture planning, implementation, code review, merge request processing and accessibility remediation. Garner called the change "a mental model shift from writing code to directing an AI team."
4. **Apply it to specific tasks.** Code documentation dropped from two weeks to four hours. An AWS cost management analysis tool was built in 30 minutes and was projected to save hundreds of thousands of dollars annually.
5. **Measure the full cycle.** Smartsheet built dedicated reporting that ties token usage to code written, pull requests merged and code deployed. Garner said this is how the company surfaces patterns that work and shares them across the organization.

Smartsheet reported that its 500+ engineers using Claude Code shipped 3x more code and merged 31% more pull requests than peers on the same teams. Its highest performers reached 5 to 7x their previous output, and cycle time across the organization fell 28%.